A radio station's playlist-blurb service has workers in Python, TypeScript and C#. The lead wants a single last-resort handler in each worker so that no Claude failure ends the process, and asks whether one class is enough.

Each Claude SDK has a broad class, and each leaves a gap. In Python and TypeScript it is `APIError`, which covers error responses, error events in a stream, client timeouts and connection failures before a response arrives. It misses a dropped stream. In C# it is `AnthropicException`, which misses both a dropped stream and a client timeout, the case where the SDK stopped waiting.

The gaps need extra handlers. Python adds `httpx2.TransportError`. TypeScript adds `AnthropicError` for `client.messages.stream()`, or the runtime's own error, such as `TypeError`, with `stream: true`. C# adds two .NET classes:

```csharp
try { await StreamBlurbAsync(); } // the worker's own call
catch (AnthropicException) { LogFailure(); }
catch (TaskCanceledException) { LogTimeout(); }
catch (IOException) { LogDroppedStream(); }
```